The Contentful MCP plugin in the Claude marketplace includes, in its tool list, tools that work on AI actions in Contentful. They include `create_ai_action`, `delete_ai_action` and `get_ai_action`, along with `get_ai_action_invocation`, which is named for an invocation of an AI action. Like the other tools, they can be toggled on or off individually in the Contentful Remote MCP App.